**I shape successful `ant` output with `--format` and `--transform`. What's the equivalent when the Claude API returns an error?**

The Anthropic CLI (`ant`) has a matching pair of global flags for error responses: `--format-error` and `--transform-error`. They behave like their counterparts. `--format-error` chooses the output format, and `--transform-error` applies a GJSON path (an expression that selects fields from JSON) to the error.

```sh
ant beta:agents retrieve --agent-id agent_01... --format json --format-error json
```

If you pick a string out of an error with `--transform-error` and want it without quotes, add `-r` (`--raw-output`). That unquoting of error strings requires `ant` 2.7.0 or later, so check your installed version before a script depends on it.